The founder of a small cycling apparel company already has an AthenaHQ account to track how AI answers present his brand. He spends much of his working day in Claude, and he would prefer to look at his numbers and organize his work there instead of switching between windows.

A plugin for AthenaHQ, listed in the Claude marketplace with an "Add to Claude" link, covers this. AthenaHQ is a platform for measuring and improving how brands appear across AI answer engines, and the plugin lets authorized users analyze their brand's AI visibility and manage their AthenaHQ workspace from Claude. It brings metrics, sources, competitor benchmarks and content workflows into Claude. He would authenticate with AthenaHQ OAuth or an API key, and he would reach only the organization and websites available to his AthenaHQ account.